**Which citation type points to which kind of location**

A text block in the Claude Messages API can cite by characters, pages, blocks or search results. Character ranges (`start_char_index`, `end_char_index`) use `char_location`. Page ranges (`start_page_number`, from 1, and `end_page_number`) use `page_location`. Block ranges (`start_block_index`, `end_block_index`) use `content_block_location`. Those three identify the document with `document_index` and `document_title`. A web result with `encrypted_index`, `title` and `url` is a `web_search_result_location`. A result with `search_result_index`, `source`, `title`, `start_block_index` and `end_block_index` is a `search_result_location`. Every type has `cited_text` and goes in the block's `citations` array.